**`test_generate_access_token` and `test_verify_expired_token`**

These two tests check JWT handling in the sample authentication suite of Anthropic's guide "Scaling agentic coding across your organization". `test_generate_access_token` decodes a new access token with the HS256 algorithm and asserts three claims: `user_id`, `type` and `exp`. `test_verify_expired_token` encodes a token whose `exp` lies one hour in the past and expects verification to call it invalid.

```python
token = auth_system.generate_access_token(user_id)

decoded = jwt.decode(token, "test_secret", algorithms=["HS256"])
assert decoded['user_id'] == user_id
assert decoded['type'] == 'access'
assert 'exp' in decoded
```